A value of "global,us" in a workspace creation record from the Claude Compliance API is a single string, not an array, naming the inference geos the workspace permits. The value "unrestricted" means that all geos are permitted. This string lives in `allowed_inference_geos`. The geo that the workspace falls back to for requests that name none is stored in `default_inference_geo`. Both optional fields belong to the `platform_workspace_created` activity from `GET /v1/compliance/activities`.